# Questions and answers about tools in Message Batch requests

These answers cover the `tools` and `tool_choice` parameters, which sit inside a request's `params` when you call `POST /v1/messages/batches` in the Claude API.

**What changes when I include `tools`?**
The optional `tools` array defines tools that the model may use. Once it is present, the response may include `tool_use` content blocks, each representing one use of a tool.

**Who runs the tool?**
The answer depends on its type. For client tools, you run it with the input the model generated, and returning the output in a `tool_result` block is optional. Server tools, such as the web search tool, are the second type, and each has its own behavior described in its own documentation.

**How does the model know which call my result answers?**
The `tool_use_id` of your result repeats the `id` of the call. Suppose the model produced this block:

```json
{"type": "tool_use", "id": "toolu_01D7FLrfh4GYq7yT1ULFeyMV", "name": "get_stock_price", "input": {"ticker": "^GSPC"}}
```

You would place the following block in a subsequent `user` message:

```json
{"type": "tool_result", "tool_use_id": "toolu_01D7FLrfh4GYq7yT1ULFeyMV", "content": "259.75 USD"}
```

**Can I control whether a tool gets used?**
Yes, through the optional `tool_choice` parameter. It determines whether the model uses a specific tool, uses any available tool, decides by itself, or uses no tools at all.

**Are tools only for calling functions?**
No. Running client-side tools and functions is one use, and tools also fit any case where you want the model's output to follow a particular JSON structure.